The startup log of a ski resort's self-hosted Managed Agents server contains the words `the database has not applied`. The team that runs its lift-ticket support agents also can't find the session-review page in the console.

Both symptoms concern risk detection, the feature that reviews agent sessions and flags high-risk ones. It relies on database tables, and this log line calls for running the database migration again. The steps differ by deployment.

On Kubernetes, apply the change, which runs the migration.

On Docker Compose, run two commands in this order. Use a terminal with no `ANTHROPIC_`, `CMA_`, `SSL_CERT_`, or proxy variables set, and the same `COMPOSE_FILE` value or `-f` options that started the stack:

```bash
docker compose up -d
docker compose restart cma-server
```

On any other deployment, run `cma-server migrate`, and then restart the servers.